Someone worried that another person could get into their email, and from there into their Claude account, can add a second check at sign-in. After the usual email, Google, or Apple sign-in, a six-digit code arrives by text, and typing it in confirms the account holder's identity. Claude calls this two-step verification by text message. Free, Pro, Max, Ultra, and Team users can turn it on, except those in an Enterprise-plan organization or an organization that requires single sign-on (SSO).